**Full control and hidden apps**

Full control is the computer use mode in which Claude, running in the Claude Code CLI on macOS, takes over your screen. In this mode, other visible apps are hidden so that Claude interacts only with the apps you approved for the session. The terminal window is the exception and stays visible, which lets you watch the session as it runs. Once Claude finishes the turn, the hidden apps are restored automatically. Computer use requires macOS 14 or later and is available on Pro, Max, and Ultra plans, and in public beta on Team and Enterprise.